**Could someone share a working curl command for listing the service accounts in a Claude API workspace? I'm not sure which headers it wants.**

This calls the List Service Account Workspace Members endpoint, with your workspace's ID in `WORKSPACE_ID`:

```bash
curl https://api.anthropic.com/v1/organizations/workspaces/$WORKSPACE_ID/service_accounts \
    -H 'anthropic-version: 2026-10-21' \
    -H "Authorization: Bearer $ANTHROPIC_API_KEY"
```

Don't be misled by the variable name `ANTHROPIC_API_KEY`. The bearer token has to be an OAuth access token with the `org:admin` scope, which comes from `ant auth login --scope org:admin` or a workload identity federation rule. An Admin API key is not accepted. The `anthropic-version` header, set to `2026-10-21` above, is optional for this endpoint.